When a finished report raises a cash question, Claude can offer "Cash forecast," which runs `cash-flow-snapshot`. "How's the business doing?" runs `business-pulse` for the picture surrounding the figures, and "The weekly pack, on schedule" runs `/report-pack` to add context on a cadence. No more than three offers appear, led by the most relevant, and none that the owner already turned down that session. They follow a one-line note that the report ran and its definition was saved. This is the closing routine of report-builder in Anthropic's Small Business plugin.